Claude via AWS AI Factories, the offering that lets an enterprise run Claude in its own data center on a dedicated deployment built and operated by AWS, is available in approved geographies. Anthropic stated this condition when it announced availability on Dec 2, 2026. Enterprises with questions about running Claude in their own data center are directed to contact their Anthropic account team.